# Worked Example: One Voice Message to Claude Duet

Priya organizes events and has access to Claude Duet, the proactive agent in research preview that a person messages like a trusted coworker. It accepts typed or voice messages in one ongoing thread, and it handles quick requests, bigger tasks and ongoing work that it keeps moving while she is away.

She could begin with one small task, to see how Claude Duet works in her apps, or ask what it could take on and pick from suggestions drawn from her email and calendar. She chooses the third way to start and records her whole to-do list as one message, in no particular order:

> "When is my next meeting with the caterer? Track replies to the invite I sent Tuesday, and add attendees to the event tracker doc. Email the venue about the headcount. I also need the monthly report."

Claude Duet can answer a quick question like the first one right away and turn the remaining items into tasks.

Priya has something specific in mind for the report, so she steers it with extra lines, each doing a different job:

- **Where to look and which app to use:** "Use last month's report in my Drive as the template."
- **What kind of result to return:** "Turn what you find into a one-page summary I can forward to my team."
- **A recurring schedule:** "Do this every Friday afternoon."

Sending the venue email is an important action. When Claude Duet checks with Priya about it, it shows what it is about to do and waits for her approval. She is in a meeting and can't respond, so it finishes the rest of the task and brings the approval back later. It won't always ask first, though, for example when it runs a task she has scheduled.